A champion, in Claude Academy's playbook for rolling out Claude across an organization, is an enthusiastic adopter who helps drive peer adoption within a department. The playbook gives three marks of a good one. The person is a power user already getting value from AI tools, and those tools do not have to be Claude. The person is willing to build and experiment on behalf of their team. Admins also trust the person to help gather departmental feedback and to surface blockers.